Who gets the final say on whether Claude Code loads only organization-managed and built-in mods? Neither a person's nor a project's settings, nor a `--settings` file, because only managed settings are consulted, with `$.settings.read({ source: "policy" })`. A host passing `--managed-settings` may enable the restriction but never disable it. The administrator's value under `cc-plugin-sec-default@builtin` wins over the host's, `false` included, and the host's document is dropped entirely where an administrator's managed settings apply without `parentSettingsBehavior` set to `"merge"`. These rules govern `sec-default`'s `allowManagedModsOnly` option.